# Worked example: a maintainer clears three Claude Approvals waits

Priya has write access to a repository, so Claude Approvals regards her as a maintainer, the kind of person that it can wait for on a fork's pull request. The repository is outside observe mode (no check title starts **(observe mode)**), and rules in `.claude/approvals.yml` cover the changed files in all three pull requests.

**First pull request, from a fork.** Priya reads the diff and wants to vouch for the commit, so that classifiers such as Code Review can run for it. She starts to type the short form:

```text
@claude approvals rerun
```

With no SHA, the command can cover the commit that is latest when she posts the comment. She prefers to name the commit, confirms that the latest one is the one she read, and posts this as the comment's only text:

```text
@claude approvals rerun 3f9c2a7e41b85d06c9e1f47a2b6d8035ce914b72
```

**Second pull request, opened by Tomas, who has no write access.** Under these conditions, the **Claude Approvals** check can pass only once a maintainer other than the opener approves, exactly as on a fork's pull request. Priya didn't open it, so she reviews the change and approves.

**Third pull request.** One of its rules uses `"!pr/authors"`, which excludes authors from an approval seat, and the check's title reads **Cannot tell who wrote this change**. The steps for that title are in the check's summary, so Priya opens the summary and follows them.